**Knowing what to ask before signing**

To negotiate better terms or clear up doubts ahead of a commitment, a buyer needs specific questions for each vendor call. The raw material is in the proposals: vague terms, gaps in information, extra charges for add-ons and possible concerns. Once Claude has compared those proposals, the buyer can continue the conversation and ask it to convert these findings into questions, which yields a prep document for the vendor meetings.